The write-spec skill, part of Anthropic's product-management plugin in the GitHub repository anthropics/knowledge-work-plugins, writes feature specs and product requirements documents (PRDs). Its advice on acceptance criteria, the conditions that describe a requirement's expected outcome, is to cover three kinds of situation: the happy path where everything goes as intended, error cases, and edge cases. The skill adds that the criteria should state what should NOT happen, which it calls negative test cases.